**What's the overall method in Anthropic's single agent loop kit?**

It has three stages: Measure, Combine and Fold.

1. **Measure.** Find the evals you already have, fill the gaps, and score the system as it stands today. If you have no eval, the kit builds one with you.
2. **Combine.** Merge the subagents that always run together.
3. **Fold.** Take each remaining subagent, one at a time, turn it into a skill and tools in the main agent, and compare the results.

Not every subagent gets folded. The single agent loop kit keeps the ones that earn their own context, and the main agent calls those as tools.